**`azure/login@v2` in a Claude Code Microsoft Foundry workflow**

`azure/login@v2` signs a Claude Code GitHub Actions workflow in to Azure using three repository secrets. The Claude step then selects Microsoft Foundry with `use_foundry: "true"`. Replace `your-resource-name` with your Foundry resource name, from which Claude Code builds the endpoint URL. The `github_token` value comes from an earlier custom GitHub App step with the id `app-token`.

```yaml
- name: Authenticate to Azure
  uses: azure/login@v2
  with:
    client-id: ${{ secrets.AZURE_CLIENT_ID }}
    tenant-id: ${{ secrets.AZURE_TENANT_ID }}
    subscription-id: ${{ secrets.AZURE_SUBSCRIPTION_ID }}

- uses: anthropics/claude-code-action@v1
  with:
    github_token: ${{ steps.app-token.outputs.token }}
    use_foundry: "true"
    claude_args: '--model claude-sonnet-5'
  env:
    ANTHROPIC_FOUNDRY_RESOURCE: your-resource-name
```